Claude Sonnet 5.6 is the current Sonnet model, and users of the legacy Claude Sonnet 5.5 should consider migrating to it. Three specifications carry over unchanged: the base price of $2 input and $10 output per million tokens, the 1M-token context window, and the 128K max output. The reliable knowledge cutoff advances from June 2026 to October 2026, and the default effort on the Claude API goes from `high` to `medium`.